**Q: I added web fetch to a Messages API call. What does a successful fetch look like in the response?**

Web fetch is the Claude API tool that retrieves webpages and PDFs. After the `server_tool_use` block requesting the page, you get a `web_fetch_tool_result` block whose `tool_use_id` points back to that request. Its `content` has `type: "web_fetch_result"` and three fields: `url` is the address fetched, `content` is a document block with the retrieved material, and `retrieved_at` records when it was retrieved.

```json
{
  "type": "web_fetch_tool_result",
  "tool_use_id": "srvtoolu_01234567890abcdef",
  "content": {
    "type": "web_fetch_result",
    "url": "https://example.com/article",
    "content": {
      "type": "document",
      "source": {
        "type": "text",
        "media_type": "text/plain",
        "data": "Full text content of the article..."
      },
      "title": "Article Title",
      "citations": { "enabled": true }
    },
    "retrieved_at": "2025-08-25T10:30:00Z"
  }
}
```

The page text sits two `content` levels down, in `source.data`.